**A marina disconnected by mistake and wants back in**

The office manager of a marina cut off a boat charter itinerary app while tidying up old integrations. A day later the marina asks to be charged for its Claude usage again, and the developer wonders what must be cleared first.

Nothing has to be cleared. The app uses Linked billing, part of Claude Platform OAuth (a beta service), where a connection ties the customer's Claude organization to a user profile in the developer's organization. The marina's profile reads **Unlinked** in the Claude Console, which means its connection has already ended and none is left to unlink.

The developer sends the marina through approval once more, using the `uprof_…` ID already on file. Creating a second user profile would be a mistake, because the marina's usage history would then be split across two profiles.